**Does Kubernetes spare me the outage?**

*I assumed only Docker Compose installs go offline when redeploying an old self-hosted Claude Managed Agents release, and that Kubernetes would swap pods gradually.*

Plan for an outage on both platforms. The Kubernetes procedure scales the dispatchers and servers to zero before the old charts are deployed, and the Compose procedure takes the new stack down before the old one starts.

The opening moves are identical either way. Stop your clients and let running sessions finish if they can. After that, stop any workers that you started yourself. If the old release is 0.16.x or earlier, copy the files you need at this point too, because sessions can lose them when it starts. The platform-specific commands follow.